**Worked example: a first session with Google Search Console by Markifact**

Consider a marketer who finds the plugin Google Search Console by Markifact in the Claude marketplace and wants to learn how a website is performing in search.

1. **Checking the developer.** The marketer notices that the plugin's developer tier is Verified. In the Claude marketplace, that tier means Anthropic has verified the identity of the developer behind the plugin.

2. **Learning the workflow.** Being new to Markifact, the marketer begins with the component named getting-started, which exists for onboarding and workflow guidance. It explains how to select connections and accounts, how to discover and run marketing operations, and how to work with files.

3. **Pulling a report.** For the performance question, the relevant component is google-search-console, which reaches Google Search Console through Markifact. A search performance report from it covers queries, pages, clicks, impressions, CTR (click-through rate) and position. According to the marketplace listing, the data that Markifact's Google Search Console MCP (Model Context Protocol integration) pulls includes AI Overviews and AI Mode results, and AI search results are among the component's listed uses.

4. **Inspecting a URL.** Suppose the marketer suspects that one page has an indexing issue. The listing says the MCP inspects URLs for such issues, and URL indexing checks are one of the jobs of google-search-console.

5. **Handling the sitemap.** Sitemap management also belongs to google-search-console. If the marketer asks for a change, the listing's rule applies: every change waits for the user's approval.